**Our org moved to Zero Data Retention after we'd already paired Claude Tag with Slack. I figured that purges the old transcripts. Does it?**

It doesn't. If your organization adopts Zero Data Retention or another restricted compliance configuration after pairing, Claude stops responding in Slack and new pairings are refused. Nothing that Claude Tag already stored is deleted by the change, so earlier session transcripts, memory, and routines remain on Anthropic's side.

To delete a workspace's data, an Owner has to disconnect that workspace in your Claude admin settings, and the step must be repeated for each paired workspace.